# How to Export Claude Office Add-in Data

The `claude-for-msft-365-install` plugin, in Anthropic's anthropics/financial-services repository, ships two scripts that copy the Claude Office add-in's local data: `scripts/export-addin-data.sh` for macOS and `scripts/export-addin-data.ps1` for Windows. Use them before a PC or Mac is rebuilt, reimaged or handed to someone else, and before roaming-profile or FSLogix cleanup or an Edge policy such as `ClearBrowsingDataOnExit` wipes the browser profile the add-in stores into.

**Step 1: preview.** Both scripts are read only. They read Office's storage, write only to the folder you name, and never modify, move or delete anything in Office. Without arguments they print what they found.

```bash
./scripts/export-addin-data.sh
```
```powershell
.\scripts\export-addin-data.ps1
```

**Step 2: write the export.**

```bash
(umask 077; ./scripts/export-addin-data.sh --out ~/claude-export)
```
```powershell
.\scripts\export-addin-data.ps1 -Out "$env:USERPROFILE\claude-export"
```

**Step 3: check who can read the folder.** Treat the export as a secret. The scripts set no permissions themselves, so the copy is only as private as its destination. By default, a new folder placed directly in a macOS home folder can be read by every local account on that Mac, and the `umask 077` in the macOS command exists for that reason. On Windows, a folder created directly under `C:\` is by default readable by every user of the PC. A folder that already exists keeps whatever permissions it has.

**Step 4: move it off the device.** Both example destinations sit inside the user's profile on the same machine. Before the rebuild, reimage or profile cleanup happens, move the export to storage that only the people who need it can read. Left in place, it is wiped along with the original.